Helen administers Windows machines for a school district, and all her automation lives in `.ps1` scripts. She wanted Claude Code to run commands in the shell she uses every day, without her translating each step from Bash.

The PowerShell tool is the feature for her. Claude Code 2.1.84 (March 26, 2026) added the PowerShell tool for Windows as an opt-in preview. Two conditions came with that release. It was opt-in, so updating Claude Code did not switch it on and a user had to choose it. It was also a preview, and it was introduced for Windows. Helen first runs `claude --version` to confirm that she has 2.1.84 or later. The announcement directed users to https://code.claude.com/docs/en/tools-reference#powershell-tool to learn more about the tool.